Kenji is designing a confirmation dialog: "Updating plugins will change these servers. Continue?" He needs the list of servers before anything changes.

The TypeScript Agent SDK provides it when `reloadPlugins()` is called with `{ holdOnCacheImpact: true }` (Agent SDK v0.3.268 or later), which holds a reload that would invalidate the prompt cache. The response's `cache_impact` field is present only alongside `held: true`. Its `mcp_servers_added` and `mcp_servers_removed` name the plugin MCP servers that the reload would register or drop, as scoped `plugin:<plugin>:<server>` names.

```typescript
const result = await q.reloadPlugins({ holdOnCacheImpact: true }); // q is the Query
const added = result.cache_impact?.mcp_servers_added ?? [];
const removed = result.cache_impact?.mcp_servers_removed ?? [];
```

The names are plugin-authored, so Kenji validates them before showing them in the dialog. A Claude Code executable older than v2.1.268 ignores the option and applies the reload.